Choosing a data source is holding up a small project at a bakery-ordering assistant. The developer wants a log line explaining why each of Anthropic's investigation requests ended, and the JSON files already syncing from the team's bucket seem the easiest input.

Those files won't always supply the explanation. They are Safety Case files from Enterprise Frontier Safeguards (beta), each asking the team to investigate a set of messages. When one shows `status.type` as `closed`, its `status.reason` may be `null`, even if Anthropic holds the team's response. The Safety Cases API behaves differently: on Claude Platform it always gives a reason. A workable design reads the bucket file first, logs receipt when `status.reason.type` is `responded`, and looks the Safety Case up through the API whenever the file's `status.reason` is `null`.